`workspace_human_review_disabled` is an error code that the Claude API can return with HTTP status 400 from `POST /v1/messages/batches`, the endpoint for creating a Message Batch. It means that the request's Workspace has Human Review turned off and that the operation is not available there. The fix is to use a Workspace with Human Review on. The code is found in `error.details.error_code` in the response body.